**We installed one of Anthropic's knowledge work plugins, but it's wired to tools my company doesn't use. I assume I change that in `plugin.json`?**

No, that is the wrong file. In plugins from the anthropics/knowledge-work-plugins repository, `.claude-plugin/plugin.json` is the manifest, while tool connections are kept in `.mcp.json`. To swap connectors, edit `.mcp.json` so that it points at your specific tool stack. Connectors are what link Claude to external tools such as CRMs, project trackers, data warehouses and design tools, and they work through MCP servers. The change is a file edit, since every plugin component is markdown or JSON, with no build step.